**Q: We want to back out of preinstalling on our SSH hosts. What's the rollback, and what breaks?**

Set `sshHostProgramsPreinstalled` to `false`, and have users quit and reopen Claude Desktop. If you held Claude Desktop updates only for this key, release them.

Afterward, Claude Desktop puts the remote server and Claude Code, the two programs behind SSH remote sessions, in home directories again. It therefore can't use hosts that don't run programs from there, such as a host whose home directories are on a `noexec` mount.

Turning the key off interrupts running work, and Claude Desktop can apply the change without a restart. Tell users first, and choose a time when no work runs on the hosts.